**Getting a figure to reconcile against**

After summing the rows of a project or project tag report from the Usage and Cost Analytics API (beta, header `analytics-usage-cost-2026-08-24`), you need an overall number to compare with. Expect tiny differences in the final decimal places, which come from rounding; a larger gap has another cause worth finding. The overall number, called the total, comes from sending the same request again with its group-by values removed.